In a long-running workflow, Claude Fable 5 should stop only where a person is truly required. Three conditions cover this: an action that is destructive or irreversible, a real change in scope, and input that nobody but the user can supply. On meeting one, the model is told to ask and end its turn instead of closing with a promise. Two sentences stating these rules make a sufficient checkpoint instruction, with no case-by-case list.